A freelance web consultant maintains sites for a gym, a law office and a garden center, each under its own organization. On Monday morning he has a list of edits and doesn't want to handle them strictly one at a time or push anything live before he's satisfied.

The Flint plugin, listed in the Claude plugin marketplace, covers all three concerns for sites managed with Flint's AI website builder. Users can view sites across multiple connected organizations, so his clients' sites are visible provided their organizations are connected. Users can queue up several changes at once, so he can submit his list together. And users deploy to production when they are ready, which leaves the timing with him.

He makes the requests conversationally, looks at the preview links the plugin returns when edits are complete, and then asks for publication with a request such as "Publish my site".